`ANTHROPIC_API_KEY` should not be set on the host that runs a self-hosted Claude Managed Agents worker (beta), because doing so exposes an organization-scoped credential to the agent's tool calls. The queue statistics and stop endpoints take either of two credentials: the organization API key or the environment key. The recommended setup is to call both endpoints from a machine other than the worker host, authenticated with the organization API key.